Claude Code 2.1.126 made several changes on Windows. With the PowerShell tool enabled, PowerShell is treated as the primary shell instead of defaulting to Bash. PowerShell 7 is now detected when installed via the Microsoft Store, via MSI without PATH, or as a `.NET global tool`. Clipboard writes no longer expose copied content in process command-line arguments visible to EDR/SIEM telemetry, meaning endpoint and security-event monitoring. That clipboard change also fixed selections over 22KB not reaching the clipboard.